Inference hooks, which send a Claude Enterprise organization's governed requests to its AI security server for a verdict, still govern user-driven activity around features that Anthropic runs. Four cases are governed: a session a user opens to fix a Claude Security finding, the Claude Security plugin in Claude Code, a review run locally in Claude Code with `/code-review`, and what a user types or uploads when creating a smart report. The features' own model calls, such as Claude Security hosted scans (beta), are not governed.